**I can't describe the look I want. How do I get it across to Claude?**

*I've written three paragraphs about the vibe for my poster and it still doesn't capture it. I know it when I see it, though!*

Show Claude what you mean. Upload brand styling documents and screenshots of designs you want to match, then say "match this visual approach." From those reference files Claude interprets the typography style, color relationships, spacing rhythm and overall mood. Visual examples capture subtle qualities that are hard to put into text, so reference files let you skip the lengthy written description.